When a tracing destination falls behind the volume of OpenTelemetry spans from the Claude API, the spans for requests outside a batch are kept in preference to those for batched requests. This matters with a large Message Batch, which can produce a great many spans. The first to be dropped are the `anthropic.messages.create` spans for requests in a Message Batch, so a batch's traces may be incomplete.